The `improve-email-subject` skill, part of the Email Marketing for GoHighLevel plugin in the Claude marketplace, works on email subject lines and preview texts. It improves them so that they are clear, honest and short, and so that they do not get cut off on a phone. Its description says to use it when someone asks for a better subject line or for subject line ideas.